WRTN's platform aggregates AI services across three domains: companionship, entertainment and productivity. According to Anthropic's case study on the company, this structure lets WRTN serve a wide range of user needs, from personal AI assistants to creative writing tools and productivity enhancers. WRTN is a consumer AI aggregator active in South Korea and Japan, and it uses Claude on its platform.